"List all schedule agents" is the summary of two different endpoints in the Zoom Workforce Management API, so the path or operation ID is what tells them apart. In the inventory kept by the Zoom plugin in Anthropic's `knowledge-work-plugins` repository, the one with `reports` in its path belongs to the Reports tag and is `listScheduleAgents`. The one without it is `listSchedules`, the only operation under the Schedules tag.

```
GET /workforce-management/reports/schedules/agents
GET /workforce-management/schedules/agents
```